The US and Canada accounted for 60-70% of customers, and Brazil was a growing market, in the geographic breakdown that Anthropic's case study gave for Chatbase. That customer base spans multiple languages and regions and mixes companies that sell to businesses with companies that sell to consumers. Startups use the Claude-powered support platform, and so do enterprises, with PWC named as an example.